Priya has just been asked to lead a small team that books first meetings for a logistics company's sales staff. She would like to see how another prospecting team uses an AI tool in its ordinary week, and she wants to watch on her own schedule because her calendar is full of calls.

Anthropic's webinar "Claude for Business Development Representatives" fits that need. It is available on demand, and it shows the Claude Cowork workflows that Anthropic's own business development team runs every week. Two people from Anthropic present it: John Albert, who works in Sales Development, and Taylre Duarte, Head of Global Sales Development. They walk through an inbox that drafts replies automatically and an overnight sweep that checks accounts for warm signals such as hiring intent and funding news.